# Recipe: a Bash loop that saves every message of one session

Given the ID of a Cowork or Claude Code session that ran on a user's machine, this script writes the transcript to a file, one JSON message per line. It uses the Compliance API's local session messages endpoint, which is limited to Claude Enterprise organizations (coverage of some products is in beta) and needs a Compliance Access Key with the `read:compliance_user_data` scope.

```bash
url="https://api.anthropic.com/v1/compliance/apps/sessions/local/$SESSION_ID/messages"
page=""
while true; do
  args=(--data-urlencode "limit=1000")
  [ -n "$page" ] && args+=(--data-urlencode "page=$page")
  resp=$(curl --fail-with-body -sS -G "$url" "${args[@]}" \
    -H "x-api-key: $ANTHROPIC_COMPLIANCE_ACCESS_KEY" \
    -H "anthropic-version: 2026-10-21") || exit 1
  jq -c '.data[]' <<<"$resp" >> transcript.jsonl
  page=$(jq -r '.next_page // empty' <<<"$resp")
  [ -z "$page" ] && break
done
```

Each response has three top-level fields. `data` holds the messages, `next_page` holds the cursor, and `session` is an envelope of type `compliance_local_session` with `id`, `organization_uuid`, `workspace_id`, `user`, `product_surface`, `created_at`, `updated_at`, and `tags`. The script discards the envelope, so add `jq '.session'` if you want it.

The loop never counts messages. It asks for the maximum of 1,000 (the default is 100), yet the endpoint may return fewer when a response hits its size limit. A `null` in `next_page` is the only end signal.

No `order` is sent, so the file reads oldest first. For newest first, add `order=desc` to every request in the loop. When adapting the script to several sessions, reset `page` for each one: a cursor reused with a different session or `order` is rejected with 400 as invalid. The `page`/`next_page` scheme matches the local session list endpoint.

Treat `transcript.jsonl` as sensitive, because URLs, credentials, and personal data in it are not masked.